**If a customer tells the Claude for commerce shopping agent "buy it now," is the purchase finished?**

Not yet. Claude for commerce is an open-source blueprint for commerce agents on Claude, and in its shopping agent the checkout step stages a summary. The customer then confirms that summary in your app. The agent can't complete the purchase itself, since no method on the backend interface that you implement for it places an order or moves money. Stores that use a hosted checkout follow a specific route for the link: your back end returns the checkout URL, and the host renders it. The URL is not passed through the model on its way to the customer.